**Q: Which meeting events does the Zoom plugin's WebSocket sample listen for, and where's the data?**

The usage example in the Zoom plugin's WebSocket connection reference (partner-built, in Anthropic's knowledge-work-plugins repository) registers handlers for three Zoom events on `client`, an instance of its `ZoomWebSocketClient` class. For `meeting.started` it reads `payload.object.topic`, for `meeting.ended` it reads `payload.object.uuid`, and for `meeting.participant_joined` it reads `payload.object.participant.user_name`. After the three handlers are registered, it calls `client.connect()` to open the connection.

```javascript
client.on('meeting.started', (payload) => {
  console.log(`Meeting started: ${payload.object.topic}`);
});

client.on('meeting.ended', (payload) => {
  console.log(`Meeting ended: ${payload.object.uuid}`);
});

client.on('meeting.participant_joined', (payload) => {
  console.log(`Participant joined: ${payload.object.participant.user_name}`);
});

client.connect();
```

Each handler simply logs the field it reads.